An ERP analyst notices that the live connection and the nightly export both report work orders, and she needs to know which one the plugin will trust. Claude for Manufacturing records that choice in the ERP scope part of the plant profile, filled in at onboarding Step 1 according to `erp-scope.md`. ERP scope lists the record types checked, the plant's subsidiary, locations and parts, where the part revision lives, which cost field means what, and where production work orders come from. It also states which side wins when a connector and an export overlap, and how long an RFQ (request for quotation) may wait. If her question was never answered during setup, that line says **not set** and appears on the gaps list of items still missing.